**Q: How can Capitec know why I'm calling before anyone picks up?**

That is the job of Capitec Pulse, the bank's system for working out the reason for a call before it connects. Clients call from inside the Capitec app, already logged in, over a voice service built on Amazon Connect. A caller takes seven seconds to move through the menu. In that time, agents built mainly on Claude Haiku and Claude Sonnet, running on Amazon Bedrock, assemble a picture of what has probably gone wrong. The person who answers opens with it. In Anthropic's case study, Group CIO Andrew Baker gave an example: "We would say, hey Eduardo, I see you are trying to increase your limits. Would you like me to help you?"